**`SDKSessionInfo` in the Claude Agent SDK for Python**

`SDKSessionInfo` is the metadata object that `list_sessions()` returns for each stored conversation. Session management functions are available in `claude-agent-sdk` v0.1.51 and later. Its fields include `session_id`, `summary`, `last_modified`, `git_branch`, `tag` and `custom_title`, which together supply a row in a session sidebar. The `last_modified` value is in milliseconds, so divide it by 1000 before converting it. Because `git_branch`, `tag` and `custom_title` can be empty, give them a fallback.

```python
from datetime import datetime
from claude_agent_sdk import list_sessions

DEMO_DIR = "/path/to/project"
for s in list_sessions(directory=DEMO_DIR):
    modified = datetime.fromtimestamp(s.last_modified / 1000)
    print(s.session_id[:8], s.summary, modified, s.git_branch or "-", s.tag or "-")
```